Claude Mythos Preview uses adaptive mode for thinking whenever a Claude API request doesn't specify the `thinking` parameter. For extended thinking on this model, set `thinking.type` to `"enabled"` and include `budget_tokens`. The type `"disabled"` is not supported, because Claude Mythos Preview always thinks, and sending it produces a 400 `invalid_request_error`.